For an Etsy seller asking for a better title, new tags or keywords, the Claude marketplace plugin SEO Optimize Listing for Etsy has a skill that drafts or improves the title and all 13 tags. It shows where each keyword came from, and it draws on MakeBox keyword data if the seller is signed in. This skill is write-title-and-tags.